A build bot in a team chat kicks off a long test suite for `claude-opus-5-6`, reports that the job is underway, and closes the thread as soon as Claude stops talking. The test results then have nowhere to go.

The bot is using async tools on the Claude Messages API, where a tool call can be answered with `status: "running"` before it finishes. In that setup, `stop_reason: "end_turn"`, which marks a naturally completed response, doesn't guarantee that all work is done. Claude can end its turn while the call is unfinished. The bot should use the response, keep the thread open, and send the call's result when it's ready.

An empty response needs similar care. If it arrives while the test call is still running, the bot shouldn't send a "Please continue" prompt. It follows the async tool procedure for empty responses instead.